# Hook inputs for directories, worktrees and files in the TypeScript Agent SDK

In the TypeScript Agent SDK (`@anthropic-ai/claude-agent-sdk`), each hook event has its own input type. Every such type extends `BaseHookInput` and identifies its event with a literal `hook_event_name`. Five of these types deal with directories, worktrees and files, and each one names its location differently.

`DirectoryAddedHookInput` belongs to the `"DirectoryAdded"` event. Its `directory` field holds the absolute path of the directory that was added. Its `source` field tells you how the addition happened: `"slash_command"` means the `/add-dir` command added it, and `"register_repo_root"` means the SDK control request did.

The two worktree events are not symmetrical. `WorktreeCreateHookInput` (`"WorktreeCreate"`) adds one string, `name`. `WorktreeRemoveHookInput` (`"WorktreeRemove"`) adds a different string, `worktree_path`.

`CwdChangedHookInput` (`"CwdChanged"`) holds a before-and-after pair of strings, `old_cwd` and `new_cwd`.

`FileChangedHookInput` (`"FileChanged"`) is about one file. It combines `file_path` with an `event` limited to three values: `"change"`, `"add"` and `"unlink"`.

Because the field names differ, a function that handles all five has to branch on the event name:

```typescript
function locationOf(
  input:
    | DirectoryAddedHookInput
    | WorktreeCreateHookInput
    | WorktreeRemoveHookInput
    | CwdChangedHookInput
    | FileChangedHookInput
): string {
  switch (input.hook_event_name) {
    case "DirectoryAdded":
      return input.directory;
    case "WorktreeCreate":
      return input.name;
    case "WorktreeRemove":
      return input.worktree_path;
    case "CwdChanged":
      return `${input.old_cwd} -> ${input.new_cwd}`;
    case "FileChanged":
      return `${input.event}: ${input.file_path}`;
  }
}
```

All of the event-specific fields on these five types are required, so the function needs no fallback values.